A range of 500 to 5M SKUs defines the audience that Merchkit names in its Claude marketplace listing. The users it describes are ecommerce teams that manage catalogs of that size across three kinds of outlet: marketplaces, retail partners and AI shopping surfaces. Those teams may work at a brand, a distributor or a retailer, according to the listing for the Merchkit product catalog plugin.